Zoho Desk has a listing on the Claude marketplace at claude.com/marketplace/plugins/zohodesk, and the page offers an "Add to Claude" option. The listing describes the Zoho Desk MCP Server, which lets AI assistants access and manage customer support data using natural language. The same page also refers to the integration as the Zoho Desk MCP connector and says that it enables assistants to interact with that support data in natural language.